Some users at a customer's company can't approve a product's request to link their Claude organization for payment. Approval depends on the role the person holds in the customer's organization. For Linked billing under Claude Platform OAuth, which is in beta, the approver of the developer's OAuth app must have the Admin role or the Billing role there.